# How plugin commands work with agents, skills and hooks

A command in a Claude Code plugin can work with other components of the same plugin. The command-development reference in Anthropic's plugin-dev plugin treats three of them, and the command reaches each one differently.

## Agents

A command triggers a plugin agent by naming it in the prompt. The reference's example reads, "Initiate deep code analysis of @$1 using the code-analyzer agent," where `@$1` references the file passed as the first argument. According to the reference, Claude then uses the Task tool to launch that agent. The agent has to be defined in the plugin's `agents/` directory, and it has access to the same plugin resources.

## Skills

Skills supply specialized domain knowledge. Mentioning one by name is a hint that Claude should invoke it, as in the instruction "Use the api-docs-standards skill to ensure documentation includes" followed by a list of required items. A skill referenced this way must be defined under the plugin's `skills/` directory.

## Hooks

Hooks execute automatically on events. A command can prepare the state that a hook acts on, and the reference advises documenting the interaction inside the command. Its example begins with this frontmatter:

```markdown
---
description: Commit with pre-commit validation
allowed-tools: Bash(git:*)
---
```

The body stages changes with `git add $1` and commits them with `git commit -m "$2"`. It closes with a note that the commit will trigger the plugin's pre-commit hook for validation, and an instruction to review the hook output for issues.